About 750k words fit in 1M tokens on Claude models that predate Claude Opus 4.7, but that rule of thumb overstates capacity on the tokenizer now in use. A developer sizing text against 1M tokens today should expect approximately 555k words, or around 2.5M Unicode characters. The difference comes from the current tokenizer, which arrived with Claude Opus 4.7.